To keep permissions tidy, a developer at a bike-share company writes a script that compares a Google Cloud project's role grants with an approved list and deletes anything extra. He is about to point it at the project behind the rider support bot, which calls Claude Models on Google Cloud (Anthropic managed).

One identity that nobody on the team created needs an exemption first. When `claude.googleapis.com`, the service that serves the API, was enabled, it created a service agent for the project, and that agent has role grants of its own. Those grants must stay in place. If they are removed, Claude Models on Google Cloud (Anthropic managed) stops working in that project, and the support bot stops with it.

Before running the script, he changes it so that it leaves the service agent's role grants alone in every project where `claude.googleapis.com` is enabled.